**Empty workspace list for a destination of type `all`: is something broken?**

*My telemetry destination has `workspaces.type` set to `all`. I assumed that listing its workspaces through the Claude API would return every workspace in the organization, but `data` has nothing in it. Bug?*

That result is expected. `GET /v1/organizations/telemetry_destinations/{destination_id}/workspaces` reads the workspace list attached to a destination. A destination whose `workspaces.type` is `all` has no such list, so List Telemetry Destination Workspaces returns an empty page for it. The endpoint does not expand `all` into individual workspace entries. When a script gets an empty `data` array, keep in mind that a destination of type `all` always produces that result.